Generating video, image or audio with Runway happens through the Runway API, inside the application that the developer builds, and reaching project resources takes a Runway Dev account. Both points are listed as limitations of Runway Dev, the Claude marketplace plugin for integrating Runway's API, whose scope is confined to guidance on integration and tools for managing the account.